`claims-schema.sql` defines the canonical claims schema of the fraud-detection skill in the anthropics/healthcare repository. Its location is:

```
${CLAUDE_PLUGIN_ROOT}/skills/fraud-detection/claims-schema.sql
```

The schema has six tables: `claims`, `claim_lines`, `claim_dx`, `members`, `enrollment` and `inpatient_stays`. The skill's LOAD-CLAIMS guide, which covers mapping a payer's raw claims into this layout, calls the file "the contract" and tells Claude to read it first.